**A Ruby teammate declares Claude's shell tool as a plain object. Do I do likewise in Go?**

Go has a typed form. In the Claude API's Go SDK, the bash tool is declared with `anthropic.ToolUnionParam`, a union type, by setting its `OfBashTool20250124` field:

```go
anthropic.ToolUnionParam{OfBashTool20250124: &anthropic.ToolBash20250124Param{}}
```

Watch the word order: the field reads `BashTool`, while the struct reads `ToolBash`. Your teammate's version is right for Ruby, which passes a plain object just as Python, TypeScript and cURL do:

```json
{"type": "bash_20250124", "name": "bash"}
```

Both forms declare the same Anthropic-defined tool, and neither includes an `input_schema`. Claude returns `tool_use` blocks containing commands, which your application runs in an isolated environment because they are untrusted model output.